Marco runs a small guesthouse and often needs a guest's message put into another language. He uses the Claude app on his Android phone without paying for a subscription, and he wants to know whether the tidier, card-style answers are reserved for paying customers.

They are not. Translation cards, along with quiz cards and link cards, are generally available in the Claude iPhone and Android apps on four plans: Free, Pro, Max, and Team. Marco's Free plan is on that list. The condition is the app version, because the cards come with the latest one. If his phone still has an older Claude app, his step is to update it. Anthropic's changelog entry also said the cards were rolling out.